**Glossary: terms met when reading Claude API spend reports**

**Usage and Cost Analytics API.** A pair of reporting endpoints for profiling what an organization spends on Claude. `GET /v1/organizations/analytics/usage` counts tokens, and `GET /v1/organizations/analytics/cost` reports money in cents. Give both the same date range, or the token view and the money view will describe different traffic.

**`uncached_input_tokens`.** The input in a `/usage` row that is counted apart from prompt cache reads and cache creation.

**`cache_read_input_tokens`.** The input in a `/usage` row that was read from the prompt cache.

**Cache hit rate.** The measured relationship between the two fields above: cache reads set against uncached input.

**`cache_creation.ephemeral_5m_input_tokens` and `cache_creation.ephemeral_1h_input_tokens`.** Two separate fields for tokens spent creating cache entries. Together with `output_tokens` and the two input fields, they complete the row's split.

**`cost_type`.** A grouping dimension on `/cost`. With `group_by[]=cost_type`, web search, code execution and session usage charges each come back in rows of their own, labeled `web_search`, `code_execution` and `session_usage`.

**`products[]`.** A filter on both endpoints that takes `messages_api`, `message_batches_api` and `managed_agents_api`. It retains only rows attributed to the products named. Rows carrying no product disappear from the result, and so does traffic attributed to some other product.

**Unfiltered total.** The same read made without `products[]`. Setting it beside the filtered total reveals how much the filter removed.